Failing the prefix check does not always remove a thinking block or stop the call. Picture an app on Claude Fable 5.1 that rewrote an earlier turn and never set `prefix_mismatch_behavior`: the Messages API can answer without an error, pass the mismatched block to the model as it was, and bill for it. The failure is still recorded when the beta header `thinking-binding-controls-2026-08-01` is present. It shows up in the response's `input_transformations` array as an entry of type `thinking_mismatch_allowed`.